An equity research analyst covering a software company wants the upper part of her profit forecast in a consistent order, with each cost comparable against sales from year to year.

The income statement structure in the 3-statement-model skill's formula reference, in Anthropic's anthropics/financial-services repository, provides the order. It starts from Net Revenue, shown with its growth %, and subtracts Cost of Revenue to get Gross Profit. Five expenses follow: sales and marketing (S&M), general and administrative (G&A), research and development (R&D), depreciation and amortization (D&A) and stock-based compensation (SBC). What remains is EBIT, earnings before interest and taxes.

Cost of Revenue, S&M, G&A, R&D and SBC each carry a "% of Net Revenue" line, which gives her the comparison she wants; D&A has no such line. Margins appear for Gross Profit, EBIT, EBITDA (EBIT plus D&A) and Net Income.